**Q: Does `handle_item()` take the work secret directly? What's the parameter called?**

It does, when your code claims self-hosted Claude Managed Agents (beta) work with the SDK poller. The work item's secret, which Anthropic issues for one session, can go to the worker as an argument instead of through the `ANTHROPIC_WORK_SECRET` environment variable. The names follow each language's conventions:

- Python: `work_secret`, passed to `handle_item()`
- TypeScript: `workSecret`, passed to `handleItem()`
- Go: `WorkSecret`, passed to `HandleItem()`

The value comes from the claimed item's `secret` field (`Secret` in Go). Whichever route you choose, give the secret only to the worker serving that session and never log it.